A changelog entry's type, in the anthropic-sdk-typescript `CLAUDE.md`, is one of `feat`, `fix`, `perf`, `revert`, `chore`, `docs`, `style`, `refactor` and `build`. The types `test` and `ci` are hidden commit types, so CI fails a PR whose entry has one, with or without a `!`. A change users will notice gets a changelog note even when it fixes a bug. Rejecting input that used to be accepted is one such change, and so is a different error type.